A home-renovation planner on Claude Opus 5 keeps a long thread per project and uses prompt caching, which reuses the repeated start of a prompt across requests. Most turns are open chat, but a "bill this phase" button forces an invoice call. The developer notices that the conversation history is no longer served from cache on those turns.

The cause is the change in `tool_choice`, the Claude Messages API parameter that governs tool calls. The app alternates between these values:

```json
{"type": "auto"}
```

```json
{"type": "tool", "name": "create_invoice"}
```

Changing `tool_choice` between requests invalidates the cached messages. The tool definitions and the system prompt remain cached, so only the message portion is lost. To avoid the change, the app can stay on `auto` and ask for `create_invoice` in a `user` message. Claude might then answer without the call, so the code must check for a `tool_use` block.